**My understanding is that once I point `/corporate-legal:tabular-review` at a folder, it immediately processes every document. Correct?**

No, there are checkpoints first. The `tabular-review` skill in the `corporate-legal` plugin of Anthropic's `anthropics/claude-for-legal` repository has Claude begin by confirming three things: which documents, which columns, and where the output goes. Claude then builds a typed schema, meaning a definition of the columns in which each one has a type that constrains its answer format. The schema is written to `.review-schema.yaml` and confirmed with the user. Next comes a sample run on 3–5 documents, after which Claude adjusts the schema and confirms once more. Only then does the review run across the full document set.